A support engineer named Mei is chasing an intermittent failure and wants a diagnostic record of a Claude Code run to send to a teammate. She starts Claude Code with the `--debug-file` flag and a path for the log. The file never fills up, and Claude Code shows `Debug log not written to <path>`, with her path in place of `<path>`.

The message carries its own fix, so the step is to read it and follow what it says. One such fix is restarting Claude Code with a different `--debug-file` path. That is what Mei's message suggests, so she exits, chooses another location for the log, and starts Claude Code again with `--debug-file` pointing at the new path.